**Clever labels that confuse first-time visitors**

A community college launches a course finder, and new students keep asking staff what the buttons do. The designer had given features witty names and promotional blurbs, and nobody arriving for the first time could decode them.

The frontend-design skill from Anthropic's claude-plugins-official repository sets out a different approach for Claude. Interface copy should describe what something is or does in plain terms rather than selling it. The skill also ranks the goals directly: being specific and legible to new users is always better than being clever.

In the course finder, that means a filter is labeled by what it filters, and a description says what a feature does instead of promoting it. The new student who has never seen the tool is the reader the wording has to serve.